Three things are worth catching while a Claude Managed Agents (beta) session runs: the agent finishing, the agent using a tool, and the agent saying something. Finishing is signaled by `session.status_idle`, the cue to leave the loop. Tool use arrives as `agent.tool_use`, with the tool named in `event.name`. Words arrive as `agent.message`, in the `text` blocks of `event.content`. Python code can branch on them with `match event.type:`.

```python
for event in stream:
    match event.type:
        case "session.status_idle":
            break
        case "agent.tool_use":
            print(event.name)
        case "agent.message":
            for block in event.content:
                if block.type == "text":
                    print(block.text)
```